**Do I need `anthropic.` in front of the Haiku 5.5 ID on Claude Platform on AWS?** *It runs on AWS, so I assumed it follows the Bedrock naming.*

It doesn't. Claude Platform on AWS takes the plain `claude-haiku-5-5`, and the prefixes are specific to Amazon Bedrock. The Claude Haiku 5.5 model IDs are:

| Platform | Model ID |
| :-- | :-- |
| Amazon Bedrock | `anthropic.claude-haiku-5-5` |
| Amazon Bedrock (bedrock-runtime) | `global.anthropic.claude-haiku-5-5` |
| Claude Platform on AWS | `claude-haiku-5-5` |
| Microsoft Foundry | `claude-haiku-5-5` |
| Claude Models on Google Cloud (Google managed) | `claude-haiku-5-5` |
| Claude Models on Google Cloud (Anthropic managed) | `claude-haiku-5-5` |

The two Bedrock entries also differ from each other: bedrock-runtime adds `global.` ahead of `anthropic.`.